A warehouse supervisor named Kofi lifts four days a week. He wants his assistant to do more than read charts: he would like it to look for patterns, keep coaching notes, and maintain a record of meals that he can correct when he gets a portion wrong.

The athletedata plugin, listed in the Claude marketplace, includes tools in all three groups:

```
analyze_dose_response
analyze_pattern

coaching_note_create
coaching_note_get
coaching_note_delete

food_log_entry
food_log_get
food_log_update
food_log_delete
```

The first two are analysis tools. The three coaching note tools are named for creating, getting and deleting notes. The four food log tools are named for making an entry, getting the log, updating it and deleting from it, which matches the plugin's stated ability to log meals. For Kofi's mistaken portion, `food_log_update` is the tool whose name fits the job.